**Q: I'd love to try the whole MCP OAuth flow on my laptop before signing up for a hosted provider. Is there something I can run locally?**

Yes, you can run an authorization server on your own machine, and Keycloak is one example. It has experimental support for two features that Model Context Protocol (MCP) authorization uses. One is Client ID Metadata Documents (CIMD), where a client's ID is an HTTPS URL. The other is resource indicators, the `resource` parameter that names your MCP server. Start Keycloak with this flag to enable both:

```
--features=cimd,resource-indicators
```

The flag alone isn't enough. You then have to create a client policy for CIMD and add your MCP server's URL to its resource indicator allow list.